**Design note: the Batch API is a special case under Claude Platform's review controls**

*Context.* A team is deciding whether an overnight job should use the Batch API or the Messages API. The target workspace uses Enterprise Frontier Safeguards (EFS), so Anthropic Human Review, the review by Anthropic's specialists of what automated safety monitoring finds, is off.

*Question 1: Is the Batch API permitted?* For most organizations it is, because batches work with review off. The exception is an organization with a Legacy Zero Data Retention (ZDR) arrangement, which can't use the Batch API in a workspace with review off. Moving that workspace to EFS doesn't lift the restriction. Such an organization has two alternatives: send the work through the Messages API, or submit batches from a workspace where review is on.

*Question 2: Who can review the requests?* In an EFS workspace, the organization's own team receives a Safety Case to review in place of Anthropic's team. Batch requests are a gap in that arrangement, because the organization's team can't review them.

*Question 3: Who stores the data?* Anthropic stores batches regardless of the review setting, and that holds in EFS workspaces too. If the job were rebuilt on Claude Managed Agents, Anthropic would still store data: it keeps each session's data, prompts and responses among it, and EFS doesn't cover that data.

*Decision rule.*

| Organization | Workspace review setting | Batch API |
| --- | --- | --- |
| No Legacy ZDR arrangement | Off, with or without EFS | Usable; Anthropic stores the batches |
| Legacy ZDR arrangement | Off, including workspaces moved to EFS | Not usable |
| Legacy ZDR arrangement | On | Usable; Anthropic stores the batches |